To keep users from believing an integration works when it has only been declared, a checkmark should follow a real test and nothing less. This is the rule that Anthropic's employment-legal plugin, in the claude-for-legal repository, sets in its cold-start-interview skill. An entry in `.mcp.json` shows that a connector is available; only a live response shows that it is connected. Claude is told to make a simple MCP tool call, a list or search for instance, and to mark ✓ only on a successful response, because mixing up the two states destroys trust.